Microsoft Foundry (hosted on Anthropic) lists Agent Skills as Available in the Messages API, for all Claude models. Agent Skills are modular packages of instructions and resources that extend Claude. Two limits apply on Foundry. The feature works on Hosted on Anthropic deployments only, and the skill version download endpoint, shown here, is not supported:

```
GET /v1/skills/{skill_id}/versions/{version}/content
```